**`managed_settings.resolved_sha256`**

`managed_settings.resolved_sha256` is the SHA-256 of a Claude Code session's resolved managed settings before redaction, serialized as JSON with keys sorted recursively and no whitespace. Machines with the same digest resolved the same managed settings. The `claude_code.managed_settings_resolved` OpenTelemetry event (v2.1.274 or later) carries it only when `OTEL_LOG_MANAGED_SETTINGS=1`, because a short policy can be recovered by hashing guesses. The attribute is absent on `refused` events and when no managed settings resolved. Setting the variable in project or local settings doesn't turn it on.